To have a Claude Code subagent begin its task with a skill's complete content already in context, name that skill in the `skills` field of the subagent's frontmatter. Listing `Skill` under `tools` is not the way to preload. What arrives at startup is the whole skill text, more than the short description. Skills left off the list aren't blocked, because the subagent can still invoke other project, user and plugin skills with the Skill tool.